**Q: Which events make the usual `ant` stream-reading loop for Claude Managed Agents stop? I want to know before I chain another command after it.**

Two event types end it, both in a single `case` branch:

```sh
session.status_idle|session.status_terminated) break ;;
```

The loop exits when the session terminates or when the very first `session.status_idle` arrives on `ant beta:sessions:events stream`. That branch checks only the event type and never asks why the session went idle. A session that is waiting on you, with `stop_reason.type: requires_action` (a call paused for approval, for example), breaks the loop too. The command you chain afterward therefore cannot assume that the agent finished its work. This behavior is fine for interactive exploration and demos, while application code that must react to tool events or reconnect after drops should use the SDK.